A school-timetabling agent assigns rooms with one script and teachers with another, and both rewrite `schedule.csv`. One engineer assumes the platform takes turns on shared files. A colleague promises the principal that parallel work will halve the runtime.

Neither assumption holds in Claude Managed Agents with async tools (beta, header `managed-agents-2026-04-01`), where the agent makes tool calls from scripts. Calls can run at the same time even when they change the same files, so one rewrite can collide with the other. Yet the API doesn't guarantee that any two calls overlap, so the speedup can't be promised.

Design for both outcomes. Give each script its own output file and merge the files after both finish, or make the two edits in order from a single script.